**Troubleshooting: Go SDK Tool Runner and Advisor Tool**

This entry covers two beta features of the Claude API as used from Go: the tool runner (`BetaToolRunner` in the `toolrunner` package), which loops over Claude's tool calls automatically, and the advisor tool, which pairs the request's model with a second model.

**Symptom: my loop inspects a tool call and rejects it, yet the tool ran anyway.**
The Go runner executes every tool Claude calls and adds the assistant message and results to the conversation on its own. The surrounding loop cannot veto anything. Move the decision into the tool's handler function and make it before the work begins.

**Symptom: after a denial, Claude receives a `tool_result` with `is_error: true`.**
This is the intended behavior. An error returned by a handler's approval check is delivered to Claude in that form, and the code after the check is skipped.

**Symptom: a request using the advisor tool fails with a 400.**
Check the model pair. The executor is the top-level `Model` of the request, and the advisor is the `Model` set on the tool. The advisor must be >= the executor, and an invalid pair returns 400. The combination below puts `claude-sonnet-5-6` in the executor role and `claude-opus-5-6` in the advisor role:

```go
Model: "claude-sonnet-5-6", // executor
Tools: []anthropic.BetaToolUnionParam{
    {OfAdvisorTool20260301: &anthropic.BetaAdvisorTool20260301Param{
        Model: "claude-opus-5-6", // advisor
    }},
},
```

**Symptom: I cannot find where to send the advisor's `tool_result`.**
There is none to send. The advisor tool runs on the server, so the client makes no `tool_result` round-trip for it.